Access to exactly one session is all that a per-session production container needs on a self-hosted Claude Managed Agents server. A credential valid across the whole environment would give it more than that, which is why `ANTHROPIC_ENVIRONMENT_KEY` stays out of the container: the server takes that key for all of the environment's sessions. The credential with the right scope is the work item's secret, which the server accepts for its own session and no other.